**Lab exercise: schedule an agent and verify the result (Python)**

*Goal.* Make a Claude Managed Agents agent start a session by itself every Friday evening, using a scheduled deployment, and confirm the timing. The feature is in beta. You need an existing `agent` and `environment`; on Claude Platform on AWS, the agent must have been created with `execution_identity`.

*Step 1: check your resources.* Files, GitHub, memory stores and vaults are optional attachments. If your task needs a `file` or `github_repository` resource, pick a cloud environment, since those two require one. On a self-hosted environment you may attach memory stores, but do it through the API or SDK; the Claude Console deployment form currently lacks that option for self-hosted environments.

*Step 2: write the first event and create the deployment.* The initial event starts the work in each session.

```python
deployment = client.beta.deployments.create(
    name="Friday wrap-up",
    agent=agent.id,
    environment_id=environment.id,
    initial_events=[
        {
            "type": "user.message",
            "content": [{"type": "text", "text": "Draft this week's wrap-up."}],
        },
    ],
    schedule={
        "type": "cron",
        "expression": "0 20 * * 5",
        "timezone": "America/New_York",
    },
)
```

A `user.define_outcome` event is the alternative to the `user.message` used here.

*Step 3: inspect the response.* Find `schedule.upcoming_runs_at`, the list of next fire times in UTC. For this expression and timezone, May 2026 entries look like `"2026-05-16T00:00:00Z"`. Convert one to New York time and confirm that it lands on Friday at 8:00 PM.

*Step 4: set expectations.* The listed times are the exact schedule. Jitter is applied at execution, so a start that differs slightly from the list is normal.